**A CLI file that is absent or out of reach**

The TypeScript Claude Agent SDK can resolve a path for the Claude Code CLI and still fail, because nothing is stored there or because the process has no access to what is. A "not found" report can therefore refer to a file that does exist. Verify the file's presence at that location, then verify that the process can reach it. The SDK words this failure as `Claude Code executable not found at <path>. Is options.pathToClaudeCodeExecutable set?` or as `Claude Code native binary not found at <path>`.